# Which actions in Claude Managed Agents can be taken back

Operations in Claude Managed Agents differ sharply in how recoverable they are, and the difference matters most to code that runs unattended.

**Editing an agent is recoverable.** An agent is the persisted configuration that sessions run against. Its `model`, `system`, `tools`, `mcp_servers` and `skills` are top-level fields on `POST /v1/agents`, and later changes go to `POST /v1/agents/{id}`. Each update that alters the agent yields a new version. Because a session can name an exact version with `{type: "agent", id, version}`, a team that dislikes its latest prompt can start sessions pinned to the earlier version and run that configuration again.

**Hitting a budget is recoverable.** A session that reaches its budget pauses with `budget_reached`. While paused it accepts only settle events, so an ordinary new message will not restart it. Changing the budget or removing it lets the session resume.

**Archiving is final.** No unarchive operation exists for any resource. An archived agent, environment, session, vault or credential is read-only from then on. Once an agent or an environment has been archived, new sessions cannot reference it, although sessions that already exist carry on.

| Action | Way back |
|---|---|
| Update an agent | Pin sessions to the previous version |
| Reach the session budget | Change or remove the budget |
| Archive a resource | None |

For this reason `.archive()` does not belong in routine cleanup of a session, or of a production agent, environment, vault or memory store. Archive or delete one of these only when the user explicitly asks for it.